**Half a year of session history: does enabling risk detection review all of it?**

*So we've got roughly six months of sessions piled up on our self-hosted Claude Managed Agents server, and I'm a little nervous that switching on risk detection means paying to review the whole archive.*

The first check has a fixed lookback: it reviews sessions from the last 28 days. Size your first-check estimate on four weeks of sessions instead of six months. Each review calls Claude Haiku 5.5 through your server's inference provider, which bills you for the calls. From then on, the daily check reviews new and changed sessions since the last check. Once the first check completes, an administrator can see what it cost on the **Risk detection** page.